**Q: If I skip the strategic questions during /demand-intake, will the claude-for-legal drafting step still let me produce a letter? I assume it does, with some kind of warning attached.**

That's right. The demand-draft skill in the litigation-legal plugin honors the skip, with three consequences. Its pre-draft gate runs regardless. Sections of the letter that depend on strategic-block answers receive this marker:

```
[SME VERIFY: leverage/tone/privilege not captured in intake]
```

And the `/demand-draft` command prompts you a second time, asking whether you want to complete the strategic block before drafting. That block is the group of /demand-intake questions on leverage, tone, privilege filters and related risks, asked when a demand is material or when `--full` is used.